**I deployed a supported model in Microsoft Foundry this morning under its default name. Users reopened the Claude pane in Outlook, but the new model isn't showing. Why?**

On a Foundry direct connection, the Claude add-in looks at which models are deployed only at the moment it connects, so picking up a new deployment takes a log-out and a new sign-in. Don't send everyone straight there. Have each Outlook user send a message first, choosing another model if the model menu is visible. Someone whose message goes through and who doesn't need the menu can leave things as they are. Everyone else must sign in again. Tell them beforehand that logging out deletes their saved Outlook conversations, their writing style, and what Claude has learned about their writing.